HIPAA readiness on Claude Models on Google Cloud (Anthropic managed) is available, and Anthropic documents its requirements under that platform-specific heading. The arrangement lets data be retained with safeguards that protect protected health information (PHI). It covers eligible features only: a non-eligible feature stays outside HIPAA readiness even when the request succeeds, so PHI must not be sent through it.